`shared/secret-config.md` holds the full rule for how commercial rates, such as labor and burden rates, reach the skills in the Claude for Manufacturing plugin. It covers two routes. The first is an `MFG_*` environment variable, for example `MFG_BURDEN_RATE`, which wins when it is set. The second is a confirmed rate in the `## Plant rates` file, which onboarding step 10 writes after the plant has seen the rate and said yes. Cowork users have only the second route.